An internal-knowledge search product lets employees at client companies ask Claude anything and read a free-form answer. Its maker wants to keep clients' safety data in storage that it runs itself, under its own key, and asks what each client must go through.

Enterprise Frontier Safeguards (EFS), in beta for customer traffic on Claude Platform, calls such an offering promptable: end users send open-ended prompts and get open-ended output. When a promptable offering is paired with a company-held key and bucket, every customer must be eligible.

Each client is onboarded individually by getting its user profile approved. That profile is the API record that separates the client's requests from others. The maker checks eligibility on its own systems and marks the profile as eligible, and Anthropic approves or declines it.